Pairing a chat message with an outcome definition to start the same Claude Managed Agents (beta) session is a mistake: only one of them should be sent. Which one depends on the job. If the session exists to produce one thing that can be checked, such as a PR, a report or another artifact, the default is `user.define_outcome`, whose result is graded against the developer's rubric. A request without one checkable deliverable goes in as `user.message`. Both types are sent in TypeScript through `client.beta.sessions.events.send`.